**My agent discovers plugins while it runs, so I can't know every tool definition on turn one. Am I stuck losing its reasoning each time one appears?**

No. The Claude API has an append-only route under the `inline-tools-2026-09-15` beta: append a `tool_addition` that carries the new tool definition. Because the definition is appended and nothing earlier changes, the thinking that Claude produced before it stays valid.

The route to avoid is adding the plugin to the list as a plain tool. On models that run the preserved-thinking prefix check, such as Claude Fable 5.1, the API verifies that the conversation ahead of each replayed `thinking` block is unchanged. An added plain tool fails that check as `tool_set_changed` and invalidates the blocks minted before it. `tool_addition` is a beta feature and needs that beta.